The `get_event_` tools are a group of eight event tools included in the Webull plugin for Claude, which is listed in the Claude marketplace on claude.com and connects a user's Webull account to Claude. Webull's listing shows them under its "Tools" heading in alphabetical order, starting at `get_event_bars` and ending at `get_event_tick`.

```
get_event_bars
get_event_categories
get_event_depth
get_event_events
get_event_instruments
get_event_series
get_event_snapshot
get_event_tick
```